The Batch API and fast mode move the price of Claude Opus 5.5 in opposite directions. The starting point is the base price of $4 per million input tokens and $20 per million output tokens. The Batch API applies a 50% discount to both input and output, which works out to $2 and $10. Fast mode is billed at premium pricing and provides faster output from Claude Opus 5.5.